A science department chair reading through high school materials finds that every handout presents its content as finished and beyond question. She wants a principle to bring to the next team meeting. Anthropic's `k12-lesson-plan-creation` skill, included with Claude for Teachers, lists one among its non-negotiables for grades 9–12 science: scientific uncertainty is explicit.

According to the skill, high-quality high school science acknowledges three things: where models break down, where data is limited, and what remains genuinely unknown. The reason it gives is that treating scientific knowledge as settled facts undercuts the epistemic goal of the standards, that is, their aim concerning how scientific knowledge is understood.

The chair can check a handout against those three points by asking whether it says where its model fails, where its data runs thin and what is still open.